**Decision guide: is your MCP tool ephemeral or persistent?**

How a Model Context Protocol (MCP) tool should ask for more input mid-call depends on whether it accumulates state. MCP proposal SEP-2322 (Multi Round-Trip Requests, created 2026-02-03) drew this distinction. It has Final status and serves as a historical record; the current specification is authoritative.

**If the tool keeps no server-side state, it is ephemeral.** A weather app is an example. This is the case the proposal optimizes: ephemeral tools in horizontally scaled, load-balanced deployments. The aim is for a server-initiated request inside a client-initiated request, such as an elicitation during a tool call, to work without an SSE stream, a persistent storage layer or stateful load balancing. To achieve that, a server must process each request with nothing beyond what that request contains.

**If the tool builds up state on the server, it is persistent.** Spinning up a VM that needs user interaction is an example. The proposal continues to support such tools, which generally require a persistent storage layer already. Their workflow differs slightly and leverages Tasks, though both workflows use the same data structures.

**Two older workarounds weigh differently on each type.**

- Stateful load balancing, which pins a client to one instance with cookies, is not fault tolerant. When the instance goes down, all state disappears and the tool call restarts from scratch. An ephemeral tool doesn't necessarily suffer from that, but a persistent tool does.
- Storage shared across instances becomes a critical dependency and potential single point of failure, so it needs high availability, replication and backup. It also bottlenecks horizontal scaling, and geographic distribution demands either expensive global replication or sticky routing.